**Microsoft Foundry: fallback from Claude fast mode**

Microsoft Foundry gives Claude fast mode its own model IDs. This affects client-side fallback (the SDK middleware that retries a refused request on another model) as well as retries that you write yourself. For each fallback, name a deployment of a different model from the one that refused, and choose one without `-fast`.